Grant money paid for a speed study of a citizen-science app that describes bird sightings through the Claude API. The project coordinator wants to see, in one place, how much testing was authorized, how much was used, and what standards the winners were judged by.

All three belong together in the report of a measured latency search, where many changes are weighed on an eval. The report adds a section called "the rules written beforehand". It holds the decision rules, five of them, written down ahead of the search, along with the budget for measuring that was approved and the amount that was spent. The developer copies in the rules as first written and puts the approved and spent figures beside them. That budget covers measuring only and is distinct from the cost limit per task.